Organizations using zero data retention (ZDR) on Claude Platform may ask whether geographic controls are compatible with it. The controls in question, inference geo for where the model runs and workspace geo for where data rests, form the data residency feature, which is ZDR-eligible. That eligibility comes with one qualification: Covered Models are subject to restrictions. Data residency is a stable feature, not a beta.